"Quoting and commercial" and "Plant setup" are two of the four groups in the document intake list used by the `onboarding` skill of Claude for Manufacturing. The first requests a recent quote sent to a customer, the supplier RFQ (request for quote) package if a standard one exists, standard supplier quality clauses and commercial terms, and a trade study or design memo if one has been done. The second requests a shift calendar or shift pattern, a part master / routing export, machine classes, setup times or cutting data if kept, and an approved supplier list.